A bad value in `settings.environment_id` fails in two ways in the Claude Tag API, a beta for Claude Enterprise organizations only. If it points to an archived environment, the response is `400` with `environment_archived`, and an active environment must be chosen. If it matches no environment or runner pool usable by the organization in that spot, the response is `404` with `environment_not_found`. That `404` concerns the setting, so leave the path's ID alone.